**True or false: four claims about Claude's Connectors Directory**

The Connectors Directory is the catalog of MCP servers, called connectors, that Claude's products use. Judge each claim before reading its answer.

**1. A verified connector has passed a security audit.**
False. The directory holds verified connectors and community connectors, and verification isn't a security audit. All entries, under either label, are subject to the Anthropic Software Directory Policy and the Anthropic Software Directory Terms.

**2. A developer must prove domain ownership before a server can be listed.**
False for Anthropic's directory. Proof through DNS or `.well-known` is something that only the open MCP Registry requires. The two are separate, and the registry's rule doesn't carry over.

**3. A listed connector can be recommended in chat without an extra application.**
True. Suggested Connectors, the in-chat recommendations that appear when a connector is relevant to what the user is doing, include every directory entry automatically. One condition applies: in chat on Team and Enterprise plans, Claude suggests only connectors that the organization has added.

**4. A company can pay for a higher rank or for Claude's recommendation.**
False. Usage determines ranking, in a way similar to other app stores. No connected app can pay Claude for a recommendation, and sponsored rankings, paid placements, and advertising don't exist in the directory.